**Connecting Linear or Slack on a restricted network**

Adding a third-party service such as Linear or Slack to an agent in Claude Managed Agents usually means declaring an MCP server for it. If the environment's networking is `limited`, that declaration has a network consequence: without permission to reach the servers, session creation is rejected with HTTP 400 and a message identifying the blocked hosts. Two fixes exist. List each MCP server's domain, all of them, in the environment's `allowed_hosts`, or turn on `allow_mcp_servers: true`.